**Only Auto and Claude tab Manual requests ever send session details to the provider, right? So users in other modes of Claude Desktop never will?**

That stops being true when Anthropic ends the built-in check of risky actions. From then on, in Claude Desktop on third-party (3P) with an LLM gateway, other modes can also send the `anthropic-beta` value and `safeguards` for browser actions, wherever Auto mode is allowed. `safeguards` carries session details such as rules, folder paths and a user name.

The two request types that you named are the ones that carry these items while `inferenceGatewayAutoModeServerChecks` (Server-side Auto mode checks) is on. To keep session details from your provider in Code, turn the **Allow Auto mode** setting off.